**Claude Opus 4.8 and per-message effort**

Claude Opus 4.8 lacks per-message effort, so the effort message needs a decision when you retry a refused Claude API request on it yourself. The deciding factor is the credit token, which redeems fallback credit.

- No token: leave the message out.
- With a token: leave the message in.
- With a token, and the retry returns a 400 error for the message: drop the message and the token together.